Diego administers the Anthropic organization of a retail chain. He wants a script that blocks requests for one particular integration, and a way to lift that block later. His first attempt looked for a `create` method and found none.

The beta resource he needs in the Anthropic Python SDK is `client.beta.organization.connector_request_blocks`, and it uses `set` rather than `create`. `set(directory_connector_id)` sends POST /v1/organizations/connector_request_blocks/{directory_connector_id} and returns a `BetaConnectorRequestBlock`. To remove the block, Diego calls `delete(directory_connector_id)`, which sends DELETE to that same path and returns a `BetaDeletedConnectorRequestBlock`. Both methods take only the ID.

```python
# client is an Anthropic Python SDK client
blocks = client.beta.organization.connector_request_blocks
block = blocks.set(directory_connector_id)

# later, to lift it
removed = blocks.delete(directory_connector_id)
```